**Where do I apply for access to build a sign-in-with-Claude app? I can't find the request form.**

You don't need to apply. As of December 16, 2026, you could create an app for signing in with Claude directly in the Claude Console without requesting access. Signing in with Claude, launched in beta that day, lets users of your connector, app, or website sign up or sign in with their Claude account. There is still a review, but it comes later in the flow. You create the app, test it with up to 10 test users, and then publish it for review. The guide "Set up and publish your sign-in app" walks through it.